**Four assumptions to correct before launching an MCP tunnel in Claude Enterprise**

Each statement below sounds reasonable and is wrong for MCP tunnels in Claude Enterprise, where a tunnel stack that you deploy runs a tunnel client and a proxy in front of your MCP servers.

**"Members will be connected automatically through Enterprise Managed Auth."**
Auto-connect with Enterprise Managed Auth doesn't function through a tunnel. Plan the rollout around an OAuth sign-in to the MCP server by every member.

**"Routes for the OAuth authorization server are separate from the route limit."**
They are counted like any other route. With 99 routes for MCP servers and 2 for an authorization server, the tunnel is at 101, one over the maximum of 100. The result is severe: the stack's tunnel client can't connect, and not one of its routes works.

**"A tool can take as long as it needs."**
The size and timeout limits for connectors apply, and they give a tool call up to 240 seconds. A tool that usually needs three minutes is within the limit, while one that needs six minutes is not.

**"The server certificate renews itself however we deploy."**
The server certificate is what identifies your proxy to Anthropic, and it lasts 90 days when the stack's setup component creates it. Who arranges renewal depends on the deployment. On Helm, the chart schedules it. On Docker Compose, scheduling it is your task. An expired server certificate makes requests through the tunnel fail, so a Docker Compose launch checklist needs a line for renewal.